**The working line in Claude Code's new look for VS Code**

The working line, a status line in the new look of Claude Code in VS Code, was improved in version 2.1.334 on December 1, 2026. It began showing the elapsed time. It also started naming the current state: Claude is thinking, Claude Code is starting, a slow Stop hook is running, or the server is overloaded or silent.